**Q: My guess is the questions are word-for-word the same in the student handout and the teacher guide. Is that how the skill works, or does the teacher copy get reworded?**

Your guess is correct. Anthropic's k12-check-for-understanding skill, which writes a student HTML file and a teacher HTML file for each math check, requires the item text to be identical across the two. That covers the prompts, the answer choices, their order and the figures.

The skill's instruction to Claude is to write the item text once and reuse it in both documents. Its stated reason is that this reuse "is what makes the handout safe to hand over unredacted." The teacher file adds material around those shared items, such as the correct answer and the interpretation guide.